A network administrator at a building services firm keeps a register of the outside addresses that each software integration talks to. A colleague has asked to use Claude for questions about the buildings the firm manages in InHeat Admin, so the administrator needs one more line for the register: where does the integration connect?

The answer is ai.inheat.hu. InHeat Control, a plugin on the Claude marketplace, includes a connector named Inheat Control (written with a lowercase "h" in the connector's name), and ai.inheat.hu is the address it connects to. Two other facts belong next to that entry. The plugin is read-only, and it is intended for InHeat customers in the European Union. The connector is one of three components, alongside the "control" skill and the `/project-health` command.